A platform developer on a university's internal tools team has been asked to let staff reach the school's workflow system from Claude. She wants to know whether she must build everything herself or whether something ready-made exists.

The ServiceNow connector for Claude offers two paths, both based on MCP Servers. First, she can use out-of-the-box, domain-specific MCP Servers that ServiceNow App teams have built. Second, she can build her own custom ServiceNow MCP Servers, using the ServiceNow platform capabilities her teams use today. According to the connector's listing in the Claude marketplace, both options are available, so she can start with the ready-made servers for a given domain and write a custom one where her teams need something of their own.